A three-statement model holds together when its statements agree with one another. Assets must equal liabilities plus equity. Net income from the income statement opens cash flow from operations. The change in cash is the sum of cash from operations, investing and financing, written `ΔCash = CFO + CFI + CFF`. Ending cash on the cash flow statement matches the cash asset on the balance sheet, and monthly closing cash matches annual closing cash. These rules are listed as core linkages in the formula reference of the 3-statement-model skill, part of the model-builder plugin in Anthropic's anthropics/financial-services repository.